Suppose an engineer adds an allow rule to their own Claude Code settings, or starts a session with `--allowedTools`, and neither has any effect. Yet passing `--disallowedTools` still takes a tool away, because that flag can do nothing except narrow access. Ask and deny rules in personal or project settings are skipped as well. This pattern comes from the organization's managed settings (those deployed by an administrator) being the sole settings source for permission rules, and the entry that produces it is `"allowManagedPermissionRulesOnly": true`.